**Letting Claude verify that a follow-up is finished**

Some commitments can be checked where the work lives, such as a pull request review that is waiting on you. For Claude to look at the work itself before it treats the task as complete, two things must hold. The work has to sit somewhere reachable through the connections an admin set for the Slack channel, and your logged commitment should carry the link. So when you record such a promise in your personal Claude Tag channel, the one with just you and Claude, include its link.